An engineer maintaining a fitness-coaching app has downloaded Zoom's iOS meeting kit and wonders which release the guidance in front of him was checked against, and whether sample code came with it.

The Zoom plugin's Meeting SDK iOS Guide, in the repository anthropics/knowledge-work-plugins, records the local package it checked:

```
zoom-sdk-ios-6.7.5.33005
```

That package includes `MobileRTCSample` and Objective-C sample presenters. The guide lists this check in its validation snapshot, next to its documentation coverage and its API reference snapshot.

He can compare the name of his own download with `zoom-sdk-ios-6.7.5.33005` to see whether he is on the same build that the guide was validated against. If he opens that package looking for examples, `MobileRTCSample` is the sample to find, and the sample presenters are written in Objective-C.